Picking the work is the first step in delegating a task to Claude Tag, where Claude works on requests in a workspace's channels. The user shifts from step-by-step thinking to outcome thinking by picturing a delegate who understands the workspace completely and deciding what that delegate should pull together or figure out. This step also includes checking who can see the work in the chosen channel and whether that channel is appropriate. Sensitive work belongs in a private channel.